Keeping a strict log has served one engineer well: each round on his Claude-powered museum audio guide changes exactly one thing, so he knows which edit moved the score. Now a dozen small galleries lack any notes, each causing one or two eval misses, and he hesitates to add them together.

The hill-climbing workflow for Claude apps (`/claude-api hillclimb`) makes a deliberate exception to one-change-per-round here, called a breadth pass, which drafts minimal coverage for all uncovered dimensions in parallel and applies it in one round. Three reasons justify it. The dimensions are independent, so the ceramics notes do not interact with the textile notes. The question is coverage, not attribution. And no single gallery would move the score enough to measure on its own, so adding them separately would not reveal each one's effect anyway.